`anthropics/riv2025-long-horizon-coding-agent-demo` is a GitHub repository holding an autonomous coding agent that takes GitHub issues and builds full-stack applications from them. It runs on AWS Bedrock AgentCore and uses the Claude Agent SDK. The project was made for the AWS re:Invent 2025 demo and is now archived: it is no longer maintained, receives no updates, bug fixes or security patches, and its issues and pull requests will not be reviewed. Its README describes the code as a starting point rather than a production-ready template.